A product manager at a digital-first bank notices that applications pile up while analysts check them by hand, and customers complain about the wait. She wonders whether this is her team's failing or a wider pattern. Anthropic's case study of Inscribe describes it as an industry problem. As digital transactions surge, financial institutions face increasingly sophisticated fraud tactics. Manual review, once a reliable safeguard, now creates bottlenecks that hinder growth and customer satisfaction. According to the case study, Inscribe saw this pain point especially among emerging fintechs and digital-first banks. Its answer was a suite of AI Risk Agents, powered by Claude, that automate fraud detection, document verification, and risk analysis.